A developer who signs in to Claude Code with a personal account, or with an API key issued by another organization, is running a session that the employer's no-retention arrangement does not protect. What counts is the organization that the request authenticates into. Only when that is a Claude for Enterprise organization with Zero Data Retention (ZDR) enabled does ZDR cover the session's prompts and responses.